Claude may complete a member's tool call while the install you just added has logged nothing for it. When the Claude Enterprise MCP tunnel already had an install and you deployed another with Docker Compose, run the test again, as often as it takes. Stop once the newly added install records status `200` or `202` on a `request completed` line in the log of its own proxy, `mcp-proxy`.